Claude for commerce gives its shopping agent, the in-app assistant for customers in this open-source blueprint, two kinds of discovery work. It searches the catalog, compares finalists, and converts a described need into a shortlist and a recommendation. It also plans a coordinated set of items toward a goal, such as a trip, an event, or a room, and fits the set to a budget. Products, comparisons, plans, order status, and the cart are shown as UI components rendered in the conversation.